**`"drop_block"` or stripped thinking: required after your own cut**

`"drop_block"` and removing thinking yourself are the two ways to handle the turns you keep after application code shortens a Claude API conversation. They apply on models with preserved thinking whether the code wrote its own summary or cut older turns with no summary, since either action makes the thinking in the remaining turns invalid. The problem returns with every later cut, so trim seldom and take off a large portion each time.